**Q: We wrote an AI use policy for our nonprofit's Claude account. I was going to look at it again at next year's board retreat. Is that soon enough?**

That's later than recommended. Claude Academy's tutorial for nonprofit admins on Team and Enterprise plans suggests a calendar reminder at 90 days. Three situations call for reopening the policy even earlier:

- Anthropic changes the way it handles data.
- You plan to connect a system containing client or donor data.
- The policy owner keeps getting the same question from staff, and the policy has no answer to it.

So if your development team asks in week five to connect the donor database, revisit the policy then rather than waiting for the reminder.